A pull request that already exists by the time a developer opens their laptop, prepared by an agent that has read the repository, is the outcome Anthropic's Code with Claude session on proactive agent workflows holds up in its abstract. The feature credited with producing it is routines in Claude Code. According to that abstract, routines make Claude Code behave as a proactive teammate, one that "reads your repo and opens a PR before you've opened your laptop."